**Q: Writing a coding agent in Go on Claude Sonnet 5.5. How big should `MaxTokens` be?**

For agentic coding, set it to 128,000, which is Claude Sonnet 5.5's maximum, and stream the response.

The reason to be generous is that the limit has to hold two things: the model's thinking and its reply. On Claude Sonnet 5.5, thinking counts toward the limit even when the thinking content isn't returned to you, so sizing it from the visible text alone can leave too little room. That holds for other workloads too.

The field is named `MaxTokens` in the Go and C# SDKs, `maxTokens` in Java and PHP, and `max_tokens` elsewhere, such as in Python. The rule is the same under each name.